**Q: My understanding is that Anthropic's reference structure takes priority in the job-post-builder skill, and a company's own job post layout gets brought into line with it. Is that correct?**

No, the priority runs the other way. The `gotchas.md` file for job-post-builder, in Anthropic's small-business plugin, states that "The user's format is the source of truth." Its reasoning is that silently overriding an existing job post format may conflict with internal HR or legal standards the user hasn't mentioned. The reference file `job-post-structure.md` serves as a point of comparison: Claude maps the user's format against it, spots missing sections, and asks whether to add them or keep the current format.